**A pull request I'm reviewing has an edit with only a `type` key. Is that incomplete?**

It's valid. For tool result clearing in the Claude API's context editing beta, `{"type": "clear_tool_uses_20250919"}` on its own turns the strategy on and leaves every other option at its default. That means clearing starts once the prompt exceeds 100,000 input tokens, the 3 most recent tool uses are kept, and no `clear_at_least` minimum applies. A complete Python SDK call looks like this:

```python
response = client.beta.messages.create(
    model="claude-opus-5-6",
    max_tokens=4096,
    messages=[{"role": "user", "content": "Search for recent developments in AI"}],
    tools=[{"type": "web_search_20250305", "name": "web_search"}],
    betas=["context-management-2025-06-27"],
    context_management={"edits": [{"type": "clear_tool_uses_20250919"}]},
)
```

While reviewing, confirm that the beta header is present, since the feature needs it.